A customer's refresh token isn't the only thing a refresh request carries in Claude Platform Linked billing (beta); the request also includes the app's client authentication. That has two parts. One is the `client_id`. The other is a JWT from the app's identity provider for the app's **Expected audience**, which is called the client assertion. To run Anthropic's refresh samples, either save that JWT to a file and put the file's path in the environment variable `CLIENT_ASSERTION_FILE`, or supply it in the shell variable `CLIENT_ASSERTION`, depending on which one the sample reads.